**Q: So one of the domains on my Claude Tag bundle needs changing. Do I have to remove it and add it again, or can I edit it in place from Rust?**

Domains have an `update` method. In the Anthropic Rust SDK, the beta resource `client.beta().organization().claude_tag().bundles().domains()` addresses one domain at `/v1/organizations/claude_tag/bundles/{bundle_id}/domains/{domain_id}`. There, `update(DomainUpdateParams)` sends a `POST` and `retrieve(DomainRetrieveParams)` sends a `GET`, each returning `BetaClaudeTagBundleDomain`. If you do decide to remove the domain, `delete(DomainDeleteParams)` sends a `DELETE` to that path and returns a different type, `BetaClaudeTagDeletedBundleDomain`.

```rust
// params: DomainUpdateParams
client.beta().organization().claude_tag().bundles().domains().update(params).await
```